**Does Claude Desktop need to be open for a link to work?**

The app does not have to be running when someone clicks a link meant for Claude Desktop. If it is closed, macOS, Windows, or Linux starts it first and then delivers the URL. Where the user lands is decided by the app itself, which examines the path and the query parameters of the URL and goes to the right place, such as a chat, a Cowork session, or a Code session. This handoff from operating system to app applies to URLs in the `claude://` scheme, the deep link format of Claude Desktop.